Thirty days is how long an unopened invite to a shared Claude chat lasts before it expires. During that time the sharer may withdraw it whenever they like from the share dialog on claude.ai. Sending an invite isn't a way to learn whether an email address has a Claude account, since Claude keeps that from the sharer and all invites appear identical until opened. While it waits to be opened, the invite is marked Pending.